**Q: If my Python program reaches its end while a tool is mid-run and a prompt is still unanswered, what happens to each? This is Anthropic's example client for Claude Managed Agents with async tools.**

The tool gets to finish, and the prompt is abandoned. That outcome follows from how the two kinds of background thread are started:

```python
# confirm: asks for approval and sends the user.tool_confirmation
threading.Thread(target=confirm, args=(event,), daemon=True).start()

# run: executes a custom tool and sends its result
threading.Thread(target=run, args=(event,)).start()
```

Approvals run on daemon threads, so one that nobody has answered doesn't hold the process open. Custom tools run on ordinary threads with no `daemon` flag, so the program waits for a running tool to complete before it exits. If you adapt the code, keep the flag on the approval thread and off the tool thread to preserve both behaviors.